Data sent to Anthropic with the Claude Code `/feedback` command is encrypted in transit via TLS and stored in Google Cloud Storage, which encrypts stored data at rest by default. The data is a copy of your conversation history, including code. Optionally, a GitHub issue is also created in the public repository.